**I saw "Running every layer of two businesses with Claude Code" on the Code w/ Claude 2026 lineup. I'm assuming it picks one Claude Code feature and goes really deep on it, right?**

No, that assumption is mistaken. The session's description says explicitly that it is not a deep dive on one feature. It is presented as a practical look at Claude as an operating system, with Claude Code used across every function of two businesses. The range of work the description names shows that breadth, from scoping and proposals through security scans and market research to pushing code to production.